# Pairing one workspace under an Enterprise Grid pairing in Claude Tag

On Slack Enterprise Grid, a workspace may have no pairing of its own and fall under the Grid's pairing with a Claude organization. A person whose Claude account belongs to another organization is refused when connecting that account. A Slack admin of the workspace can then send `@Claude connect` to pair that single workspace with the person's organization. Claude Tag explains this option in a DM whose title, in the Grid case, reads "This workspace isn't set up for your Claude organization yet."